**My server's tools never change. Why did MCP clients call `tools/list` again for every new session?**

The client could not assume the earlier result still held. SEP-2567, the Model Context Protocol proposal created on 2026-03-11, explained that `tools/list` was allowed to depend on the session. A database server, for instance, could reveal `query` and `list_tables` only after `connect_database` had been called. A list fetched in one session therefore could not be trusted in the next. To be safe, clients had to treat every list endpoint, including `resources/list` and `prompts/list`, as potentially session-scoped and re-fetch it in each new session. That applied even to servers like yours, whose tool set is fixed at build time, which SEP-2567 called the common case.